A recipe platform has two home-made patches. One repairs malformed arguments before running its shopping-list function. The other defines a fake tool and forces a call to it, only to get a recipe back as JSON. After a move to Claude Opus 5.5, the second patch fails, since that model answers forced tool use with a 400 error.

In the Claude Messages API, each goal has its own feature, and both are used with `tool_choice` left at `auto`. For arguments that conform to the tool's `input_schema`, the feature is strict tool use, enabled on the tool definition:

```json
"strict": true
```

For a reply that follows a fixed JSON shape, the feature is structured outputs, which takes over the job of the fake tool. The distinction is what needs the shape: tool inputs call for strict tool use, and the response itself calls for structured outputs.